Which secret does a program pick when its code names none? An operator at a bike-sharing company asks this after seeing a single warning in the logs of a Go service that sorts damage reports with Claude. The container defines both a key and a token.

With no credential passed in code, the Go SDK v2 client, the C# SDK v13 client and `fromEnv()` in the Java SDK v3 (all on API version `2026-10-21`) use the first of these that is set:

1. `ANTHROPIC_API_KEY`
2. `ANTHROPIC_AUTH_TOKEN`
3. `ANTHROPIC_PROFILE`
4. the workload identity federation variables
5. the active profile on disk

When the first two are both set, the key wins and one warning appears: logged in Go, on stderr in C#, on `System.err` in Java. If the token is the intended credential, the operator should unset `ANTHROPIC_API_KEY`.